**Is early-access Claude API functionality in a different SDK build?**

*Just started with the Claude API. I read about beta features and figured I'd need some pre-release version of the Python library to reach them. Where do they live?*

They are on the client you already create. The Anthropic Python SDK exposes most beta API features through the client's `beta` property, so a call to `client.messages.create(...)` becomes `client.beta.messages.create(...)`. Note the word "most": the `beta` property doesn't cover every beta feature.

Beta features exist so that you can try new functionality and give early feedback. You enable a particular one by naming its beta header, an identifying string, in `betas`. This request enables context editing:

```python
from anthropic import Anthropic

client = Anthropic()

response = client.beta.messages.create(
    model="claude-opus-5-6",
    max_tokens=1024,
    messages=[{"role": "user", "content": "Hello, Claude"}],
    betas=["context-management-2025-06-27"],
)
```